**Q: So I built a dropdown of people to message in my Zoom Video SDK web chat, and I fill it once when the component loads. How do I keep it current when folks come and go mid-session?**

Fetch the list again whenever participants join or leave. The receivers list, returned by `chatClient.getReceivers()`, holds the users you can send messages to. The chat guide in the partner-built Zoom plugin (anthropics/knowledge-work-plugins) says to refresh it on joins and departures, and its React example does so with one handler attached to both `user-added` and `user-removed`:

```typescript
const handleUserChange = () => {
  setReceivers(chatClient.getReceivers());
};

client.on('user-added', handleUserChange);
client.on('user-removed', handleUserChange);
```

The example removes both subscriptions with `client.off` in its effect cleanup.